**Can one `org:admin` token replace our Admin API key everywhere?**

*We'd like to standardize our Claude Console admin tooling on OAuth and drop the key.*

Nearly, but not entirely. An OAuth token with the `org:admin` scope covers almost all Admin API endpoints of a Console organization, including OAuth-only ones such as service accounts and federation rules. The default Anthropic SDK client and the `ant` CLI read it automatically from `ANTHROPIC_AUTH_TOKEN`, and it is sent in the `authorization: Bearer` header.

The token does not cover the Compliance API's Activity Feed, which takes an Admin API key (`sk-ant-admin...`). If any of your tooling reads that feed, keep a key for it. Also, a token bound to a workspace other than the Default Workspace can't use `/v1/organizations/webhooks`.